The `tool.output` span event in Claude Code's OpenTelemetry traces (beta), enabled by `OTEL_LOG_TOOL_CONTENT=1`, is written from a tool call's successful return. A call that raises an error therefore records nothing, whatever the tool. Among calls that return, no event is recorded for tools other than Read, Edit, Write, Bash, WebFetch, WebSearch and MCP tools, or for a Read that returns something other than file text, such as an image or a PDF. A WebFetch or WebSearch call moved to the background so a waiting message could reach Claude records nothing either, including its later result.